A data specialist at a food importer already knows that Claude can make and remove things in her company's reporting setup. What she wonders is whether anything exists for the work in between, such as queries, access and organizing resources.

Alongside its create and delete tools, the Millentic connector for Claude lists these nine:

```
construct_query
analyze_query_performance
compare_model_to_query
apply_source_replacement
configure_form_access
configure_interface_access
close_form
add_interface_asset
add_resources_to_workspace
```

Three of the names mention queries: `construct_query`, `analyze_query_performance` and `compare_model_to_query`. Two concern access, one for forms (`configure_form_access`) and one for Interfaces, Millentic's internal apps (`configure_interface_access`). Two begin with "add": `add_interface_asset` and `add_resources_to_workspace`. The remaining pair are `close_form` and `apply_source_replacement`. All appear among the tools on Millentic's page in the Claude marketplace.